**Half our product calls the Messages API and half runs on Claude Managed Agents. Can both show the same "here's what I'm doing" line?**

Only the Messages API half can display progress updates, which are the short notes that Claude writes between tool calls. In those requests, set `thinking.display` to `"updates"` and send the `thinking-display-updates-2026-08-18` beta. In Python, the setting looks like this:

```python
thinking={"type": "adaptive", "display": "updates"}
```

This is a beta setting that works on select models, such as Claude Fable 5.2 and Claude Opus 5.6.

Managed Agents has no counterpart. An agent has no `thinking` field, so there's nowhere to put a display value. For that half of the product, follow the agent's progress with session events.